**Q: Am I right that making a new secondary calendar in Zoom Calendar uses `calendar:write:calendar`? And what about reading, editing or deleting one?**

You're right. According to the Zoom plugin's granular OAuth scopes reference in Anthropic's `knowledge-work-plugins` repository, Create a new secondary calendar is listed with `calendar:write:calendar` or `calendar:write:calendar:admin`. The other three endpoints in Zoom Calendar's `calendars` group follow the same pattern of an unsuffixed scope or its `:admin` variant:

- Get the specified calendar: `calendar:read:calendar`, `calendar:read:calendar:admin`
- Update the specified calendar: `calendar:update:calendar`, `calendar:update:calendar:admin`
- Delete a calendar owned by a user: `calendar:delete:calendar`, `calendar:delete:calendar:admin`

The file lists no `:master` scope for any of these four endpoints.